**A code reviewer rejected my Access Transparency verifier because it fills in the expected origin from an API response at startup. Overkill?**

The reviewer is right. The origin is the fixed string that identifies your organization's transparency log (in beta), and it has the form `axt.anthropic.com/<organization UUID>`. That UUID is what makes a checkpoint, the log's signed statement, yours. It therefore must not come from the API you are checking.

Copy the UUID from the Organization page in the Claude Console at `platform.claude.com/settings/organization`, then assemble the origin string yourself. The Activity Feed's `organization_uuid` carries an identical value, but use the Console rather than the feed. The origin never changes for the life of the organization, so the string you derive stays valid.